`/rest/agile/1.0/issue/{idOrKey}/estimation` handles an issue's story points in Jira Cloud's Agile API: `GET` reads them and `PUT` sets them. It takes a `boardId` parameter, and the `PUT` body looks like `{"value":"5"}`, with the number written as a string. The jira-api skill in Anthropic's claude-tag-plugins repository also lists `PUT /rest/agile/1.0/issue/rank`, which re-ranks issues.

```
PUT /rest/agile/1.0/issue/{idOrKey}/estimation
{"value":"5"}

PUT /rest/agile/1.0/issue/rank
{"issues":["PROJ-2"],"rankBeforeIssue":"PROJ-1"}
```